**Do I have to get an embeddings API key before I can try the MongoDB Atlas notebook for Claude Managed Agents? I figured vector search needs one.**

Not for loading the data and building the indexes. The cookbook's seed fixture, loaded from `example_data/mongodb_on_cma/`, ships with precomputed embeddings, so these Python steps run with no embedding provider key:

```python
docs = prepare_seed(load_seed(), now=datetime.now(UTC))
count = seed_collection(coll, docs)
ensure_indexes(coll, dim=EMBED_DIM)
```

`coll` is the pymongo `transactions` collection, and the functions are the cookbook's own helpers. The vector search example also avoids an embedding API call, because it reuses a stored document's embedding as the query. You still need a MongoDB connection string in `MONGO_URI`.